"The current date and time is 2025-04-03, 12:54:00." Claude gave this answer to "What time is it?" in the Claude Academy example for Amazon Bedrock, even though Claude lacks access to real-time information such as the precise time of day. The value came from a tool result that the developer's server returned, containing "2025-04-03 12:54:00" and marked with status "success". The tool that produced it was `get_current_datetime`.